**"Is it still running?"**

A user hands an agent a forty-step dependency upgrade, watches a blank screen for several minutes, and finally receives a message about one last test run. If the agent uses Claude Fable 5.1, this matches the model's default behavior: compared with Claude Fable 5, it produces less text for the user while it works through tools. A job like this one is where the difference is most visible, because the quietness grows with the length of the tool chain and with the effort level.